**Reading release and deprecation times for Claude models**

Code that displays a model's release time from the Claude Models API has to allow for an epoch value, which may appear when the real release date is unknown. That RFC 3339 timestamp lives in `created_at`. Code that displays when a model was last deprecated has to allow for `null`, the value for any model still in the `active` lifecycle stage. Models in the `deprecated` and `retired` stages carry an RFC 3339 time for their most recent deprecation, in the field `deprecated_at`.